Three tools, Read, Edit and Glob, are declared for the slash command that captures a Claude Code session's learnings into CLAUDE.md. They appear on a single line of the frontmatter, the header at the top of the command's Markdown file:

```
allowed-tools: Read, Edit, Glob
```

This declaration belongs to `/revise-claude-md`, defined in `plugins/claude-md-management/commands/revise-claude-md.md` within Anthropic's claude-plugins-official GitHub repository.